# Review: proxy settings for Claude Desktop SSH sessions on a Linux host

**Change under review.** The author added this block to `~/.claude/settings.json` on the Linux machine `devbox`, where Claude Desktop runs Claude Code sessions over SSH, and reports that messages to Claude still fail.

```json
{
  "env": {
    "HTTPS_PROXY": "http://proxy.example.com:8080",
    "NODE_EXTRA_CA_CERTS": "/etc/ssl/certs/example-ca.pem"
  }
}
```

**Comment 1: the shape is right.** The proxy and the CA certificate file both go under `env`, in the remote machine's file. Please confirm that the file's earlier keys were kept.

**Comment 2: finish the retry sequence.** You resent the message, which is the first check. Start a new session next. Only when that one fails too should we look for another file that sets a proxy or CA variable.

**Comment 3: look for a competing value.** Another file on the remote machine may define the same variable, and its value can take precedence over `settings.json`. The error `The proxy setting isn’t a valid URL` points the same way. From a terminal on your computer, run:

```bash
ssh devbox env
```

If a proxy or CA variable appears, edit it in the file that sets it. Candidates include `~/.zshenv`, `/etc/environment` and `~/.bashrc`.

**Comment 4: editing that file isn't the last step.** Desktop runs a helper program on the remote machine. For sessions to receive the new value, quit Desktop and end the helper's processes. Don't go on to delete `~/.claude/remote/`. Running tasks get interrupted, so pick a moment when that is acceptable.